**Which recipients waive privilege, according to use-case-triage**

Sending privileged output to vendors, company-wide lists, public channels, a counterparty or opposing counsel, or, for work product, clients waives the protection, according to Anthropic's claude-for-legal Privacy Counsel plugin. For that reason Claude is instructed to find out where a triage result is going before writing it, and to ask whether any named recipient falls within the privilege circle. In the `use-case-triage` skill of `privacy-legal`, this step is called the destination check.